OCR in the Contract Reasoning skill of Anthropic's Claude for Healthcare plugin is not offline. The first OCR run downloads the tesseract language file `eng.traineddata`, about 15 MB, and caches it; on macOS the cache is `~/Library/Application Support/tesseract-rs/tessdata/`. An airgapped host needs that file pre-staged and `TESSDATA_PREFIX` set, otherwise extraction of scanned contracts fails with no obvious cause. Text-layer extraction with liteparse's `lit parse --no-ocr` requires no network.